**Enterprise Admin API key as organization selector in Claude Tag**

The Enterprise Admin API key does more than authenticate a Claude Tag API request: it also fixes the organization that the request acts on. Requests never name an organization, so the key's own organization is always the one read or changed. One ownership condition applies, which is that the key must belong to the Claude Enterprise organization as a whole. The Claude Tag API manages Claude Tag in Slack and is a beta for Claude Enterprise organizations only.